**Running a deployment with AWS credentials**

Farah administers cloud infrastructure for a furniture retailer that uses Claude Platform on AWS. She wants to start an agent deployment immediately, but the snippet a teammate sent points at `api.anthropic.com` with an API key, while she works with AWS credentials.

The beta Run Deployment Now endpoint has its own request form on Claude Platform on AWS. The host name includes her AWS region, and curl signs the request through `--aws-sigv4` with her access key and secret:

```bash
curl https://aws-external-anthropic.$AWS_REGION.api.aws/v1/deployments/$DEPLOYMENT_ID/run \
    -X POST \
    -H 'anthropic-version: 2026-10-21' \
    -H 'anthropic-beta: managed-agents-2026-04-01' \
    --aws-sigv4 "aws:amz:$AWS_REGION:aws-external-anthropic" \
    --user "$AWS_ACCESS_KEY_ID:$AWS_SECRET_ACCESS_KEY" \
    -H "x-amz-security-token: $AWS_SESSION_TOKEN" \
    -H "anthropic-workspace-id: $ANTHROPIC_AWS_WORKSPACE_ID"
```

The session token goes in `x-amz-security-token` and the workspace identifier in `anthropic-workspace-id`. `$DEPLOYMENT_ID` is the unique identifier of the deployment that Farah wants to run.